How does an appliance-repair network know that the troubleshooting folder going live today is the very one its reviewer read last week? The developer's current method is to compare file names and glance at modification dates, which says little about the contents.

The folder is an Agent Skill, a `SKILL.md` file with bundled scripts and resources that guide Claude. Integrity verification for Skills relies on checksums, values computed from file contents that change when the contents change. The practice has two steps:

1. Once a Skill has been reviewed, compute its checksum.
2. At deployment time, verify the Skill against that checksum.

The repair network records the value at sign-off and checks it just before uploading through the Skills API. A mismatch means the files differ from what was reviewed, and any update needs a full security review of its own.